The cold-start-interview skill belongs to the AI Governance plugin (`ai-governance-legal`) in Anthropic's claude-for-legal GitHub repository. It interviews an AI governance team and has Claude write the results into a Markdown template titled "AI Governance Practice Profile". The profile carries the date on which the interview wrote it, and its opening line tells the user to "Edit this file directly." To regenerate it, the user re-runs the full interview with the `--redo` flag:

```
/ai-governance-legal:cold-start-interview --redo
```